One mistaken belief that has appeared in forum threads is that adopting GraphQL for Zoom removes the role of webhooks. That assumption is wrong, since GraphQL does not replace them. The correction is given in `graphql-queries.md`, which lists it as one of two forum pitfalls, the other being confusion between GraphQL "cursor" pagination and REST `next_page_token`. That file belongs to the Zoom plugin for Claude, a partner-built plugin in the anthropics/knowledge-work-plugins GitHub repository.